**Does `storage_capacity_reached` mean the shortage is on Anthropic's side?**

Yes. In the Claude API's beta External Storage endpoints, which handle buckets registered from an organization's own cloud account, `storage_capacity_reached` is an HTTP 400 saying that Anthropic has no room for this External Storage at the moment. The way forward is to contact your Anthropic account team. The error's details object, `BetaStorageCapacityReachedErrorDetails`, carries the `error_code` along with a `field` string, which names the request field at fault. This is separate from `storage_attach_limit_reached`, which concerns a Workspace's lifetime limit of 100 attached External Storage resources.